**If Claude reviews code at Deepgram, doesn't it hold every project to the same bar and block on every little style issue?**

It is set up to do neither. At Deepgram, the speech-model startup, code review runs through Claude on rubrics that encode where each project sits in its lifecycle, so the project's stage is part of the review. Claude also gets an explicit instruction not to block on nits, meaning minor quibbles, while staying alert to security issues.

Review isn't Claude's only job outside of writing code. Anthropic's case study says Claude also runs in Deepgram's Slack, where it provides ambient briefings and standup recall.